"How fast can we go further?" rather than "should we try this?" was the question the HubSpot Marketing team asked when Claude Cowork became available to it. The reason was prior experience: before Cowork, those marketers were already heavy Claude users, with individual chats, shared projects, artifacts and integrations woven into everyday work. This account comes from Chloe Tambe, HubSpot's Director of AI Transformation, speaking in a Claude customer Q&A.